# How to resume a terminal session from an SSH host in Claude Desktop

These steps are for Claude Desktop 6.28899.6 or later on Amazon Bedrock, with a Claude Code session saved on a Linux or macOS host.

1. **End the session where it ran.** Type `/exit` in its terminal. The resumed session continues in the same file, and a conversation that is open in two places can lose messages. Claude Desktop shows `This session may be open somewhere else` when it sees another process on the host, but it can miss one.

2. **Start a new session in Code** on the SSH host, in the folder where the earlier session ran.

3. **Check the mode.** The resumed session starts in whichever mode the new session would have used, with one exception: Bypass permissions turns into Accept edits. Your first message can therefore run in Auto mode on a conversation you haven't read, and Auto mode doesn't protect you from what the file holds. You can change the mode afterward.

4. **Type `/resume` before sending anything**, and select a session that you recognize. A title is enough to select a conversation you have never seen, and Claude Desktop doesn't vouch for a file's contents. The Claude Code engine takes the conversation as its own earlier turns and, as with `claude --resume`, acts on what is recorded without asking you. Scheduled prompts, for example, are set up again and run when due.

5. **Send a message** to continue.

6. **Delete the session in Claude Desktop when you want the copying to stop.** Resuming keeps a copy of the conversation on your device. Deleting removes that copy, while the host's file stays, including the turns that Claude Desktop added. Automatic deletion through `codeSessionRetentionDays` leaves both session and copy alone unless `codeSessionRetentionIncludeSshAndWsl` is also `true`.